"Using LLMs to secure source code," Anthropic's guide of May 27, 2026, recommends equipping a vulnerability discovery agent with tools to search and read code, such as grep and glob, along with security tools like static analysis (SAST) scanners or fuzzers. Teams should also ask the model which tools a task needs, supply them, and let it build its own. The guide cites a pentesting team that added tools to send requests, check responses, and query traffic logs. Its agent could test each candidate against the running application, which improved the team's true-positive rate to nearly 100 percent.